For everyday work, Anthropic described Claude Opus 5.5 as the most capable model in its Opus line at the time it announced the model's availability. That claim is Anthropic's own and is framed around day-to-day work tasks. It appears in the description of a recorded webinar, available to watch on demand, in which Anthropic staff explain the model's changes and how people can apply it to their jobs. The webinar is titled "Opus 5.5 for Work."